Daniela is wiring a chat panel into a property management app written in Go. The panel must push new input into an assistant's ongoing run and, when a tenant reopens it, fetch what has happened in that run so far.

In the Anthropic Go SDK (anthropic-sdk-go), an ongoing run is a session, and the beta resource `client.Beta.Bedrock.Sessions.Events` handles both directions on one path, /v1/sessions/{session_id}/events. `Send` issues a POST that sends events to the session, and `List` issues a GET that reads them.

```go
// sendParams: anthropic.BetaBedrockSessionEventSendParams
// listParams: anthropic.BetaBedrockSessionEventListParams
sent, err := client.Beta.Bedrock.Sessions.Events.Send(ctx, sessionID, sendParams)
history, err := client.Beta.Bedrock.Sessions.Events.List(ctx, sessionID, listParams)
```

`Send` returns `*anthropic.BetaManagedAgentsSendBedrockSessionEvents`. `List` returns `*pagination.PageCursor[anthropic.BetaManagedAgentsBedrockSessionEventUnion]`. Both take the session ID as the argument after the context, and both also return an error.